**Retiring a home-made start script**

Imani, a freelance web developer, no longer needs the script she put in place of the `claude` command, and she wants Claude Code to look after that command again. On macOS and Linux, she does this by turning `~/.local/bin/claude` back into a symlink to an installed version.

First she copies her script to another folder, because the `ln` step overwrites it. Next she lists what is installed:

```bash
ls ~/.local/share/claude/versions/
```

She picks a version number from that output and substitutes it for `VERSION`:

```bash
ln -sfn ~/.local/share/claude/versions/VERSION ~/.local/bin/claude
```

Finally she runs `claude doctor` and checks that the warning about the launcher has disappeared. From then on, Claude Code manages `~/.local/bin/claude` as it did before she replaced it.